**Practice problems: where does the cost land?**

These problems concern Usage and Cost Analytics API reports with chat and session tags, a beta feature for eligible Claude Enterprise organizations. Such tags label chats, and Claude Code and Cowork sessions, outside claude.ai projects.

**Problem 1.** A project tagged `cost_code` = `CC-4410` costs $200 USD. A chat outside it carries the same tag and costs $50 USD. State the `CC-4410` total under each kind of report.

*Answer:* A report with chat and session tags gives $250 USD. A report by project tag gives $200 USD, because it counts project tags alone, and it lists the chat's $50 USD with no value.

**Problem 2.** One member works inside a tagged project in the morning and in a tagged Cowork session outside any project in the afternoon. Which value does each block of usage count toward?

*Answer:* Location settles it. The morning's usage goes to the project's value, and the afternoon's goes to the value on the session.

**Problem 3.** A member changes a chat's tag after two weeks of use. Do those two weeks shift to the new value?

*Answer:* They don't. Earlier usage keeps its value when a tag changes, and also when a chat or session moves into or out of a project. Some older usage is an exception after a move.

**Problem 4.** Three `cost_code` values have usage or cost, and some usage has no value. How many rows does a request grouped by `tags.claude_apps[cost_code]` return?

*Answer:* Four: one per value, plus one for usage with no value. That last row can hold cost even from members who tag everything they do, since some cost has no tag value.